**Where tests go and how they run in the sample backend monorepo**

To know where to put a test and how to run it, the agent in a Claude Managed Agents example can turn to a single house rule. Tests are kept beside the code in files named `*.test.ts`, and they are run with this command:

```sh
pnpm test
```

This convention comes from the sample skill `backend-conventions`, whose `SKILL.md` file sits under `examples/managed-agents/coding-agent` in the anthropics/terraform-provider-anthropic repository on GitHub. Its frontmatter says the rules are to be applied to every change and review.